**How strict is Anthropic's xlsx skill about formula errors, and what if the error was already in the file before Claude touched it?**

The xlsx skill in anthropics/skills requires zero formula errors. It tells Claude never to ship while the recalculation script `recalc.py` reports `errors_found`. One exception exists: a sound formula that reports `#NAME?` because it depends on a formula in the `not_computed` list, which holds formulas LibreOffice cannot evaluate. A suspicion that an error is old has to be proven. Claude is to load the original file with `data_only=True` and look at that cell, since an error introduced during editing looks exactly like an inherited one.